**My agent's memory is getting messy after weeks of use. Is there a built-in way to tidy it?**

*I run an agent on Claude Managed Agents and its memory store now has the same note three times, plus entries that disagree with each other.*

That buildup is expected. Agents write to a memory store while they work, and each write is local and incremental, so duplicates, contradictions and stale entries pile up over many sessions. The feature for this is dreams, currently in research preview on the Claude API. A dream has Claude read your existing memory store together with transcripts of past sessions and produce a new, reorganized store. In that output, duplicates are merged, outdated or contradicted entries give way to the latest value, and new insights are surfaced.